Teams that want Claude's help with planning a campaign, producing its content, and then measuring results across channels can add one plugin for all three jobs. The same plugin helps hold copy to a consistent brand voice, follow what competitors are doing, and report which efforts are working. It is called the Marketing plugin, and Claude Academy suggests trying it when building a campaign brief in Claude Cowork.